`ResourceExhausted` limits and webhook TTLs are the defences against subscription flooding in SEP-3415, the Model Context Protocol (MCP) Events extension created 2026-10-05. `ResourceExhausted` limits bound server-side resource use. The TTL is the lifetime the server grants a webhook subscription, and a subscription that is not refreshed expires when that TTL runs out. A server that grants long TTLs or no expiry explicitly accepts the burden of retaining those subscriptions.